**Do I need my own retry loop for the Anthropic TypeScript SDK?**

*I was about to wrap every Claude API call in retry logic, since I figured `@anthropic-ai/sdk` throws on the first 429 or 500. Is that right?*

It isn't. With default settings, the SDK retries certain failures up to two times, which makes three attempts counting the original. The failures that qualify are:

- connection errors
- timeouts
- 408 Request Timeout
- 409 Conflict
- 429 Too Many Requests
- 5xx server errors

A loop of your own would sit on top of those built-in attempts. If two retries is the wrong number for your application, change it through the `maxRetries` option, which you can set on the client or on a single request.